**Q: I came across something called Harness Loop in the Claude plugin marketplace. What is it?**

Harness Loop by Thinh Le is a plugin that its marketplace listing describes as "a portable process for AI coding agents." The process moves a change through five stages in order: UI design, technical design, write, review and verify.

The plugin ships two kinds of components, five of each. There are five stage skills, one for each step of the loop (harness-ui-design, harness-tech-design, harness-write, harness-review and harness-verify), and five role agents (designer, architect, builder, reviewer and verifier), each of which owns one stage. To set it up, you run `npx @thinhledev/harness init` in a project so that the project's facts and guardrails are recorded.